**`ToolSearchToolResultErrorCode` (Claude Messages API)**

`ToolSearchToolResultErrorCode` is a string type in Anthropic's Claude Messages API that enumerates the error codes for a tool search tool result. It has four possible values, which the API reference lists in this order: `"invalid_tool_input"`, `"unavailable"`, `"too_many_requests"` and `"execution_time_exceeded"`. No other strings are listed for the type.

```
ToolSearchToolResultErrorCode = "invalid_tool_input" or "unavailable" or "too_many_requests" or "execution_time_exceeded"
```